**Experienced dev here. Which tools does the Mapbox connector expose to Claude for routing, search and elevation?**

The tool list on the connector's Claude marketplace listing includes eight whose names point to those areas. Four have routing or travel-time names: `directions_tool`, `matrix_tool`, `isochrone_tool` and `map_matching_tool`. An isochrone is the area reachable within a given travel time. For heights there is `elevation_tool`. Names tied to places and search are `category_search_tool`, `category_list_tool` and `ground_location_tool`. These belong to a longer list that also holds geometry-named tools such as `distance_tool` and `area_tool`. The connector as a whole is described as finding addresses, planning driving routes and calculating travel times with live Mapbox data.